A declined turn, in the Claude Messages API, is what a streaming refusal leaves in a conversation after a safety classifier stops the response. Its effect lasts beyond that one request. For as long as the turn remains in the history, later requests to the same model, for example `claude-opus-5-6` after a refusal from `claude-opus-5-6`, keep getting refusals. A multi-turn app should delete the turn from the history before it sends the next request.